**A `/claude-api hillclimb` round, step by step**

A round of `/claude-api hillclimb` tests one change to a Claude-powered app against a fixed eval, in a set sequence:

1. Apply the change and write `vN/change.*` in the main session.
2. Launch the eval runner.
3. Verify the runner's output on disk.
4. Regenerate `report.html` with the report builder, full or lite.
5. Choose the next change.

After step 4 the user is told the score and the report's path.